**Answering one question across several quarterly reports**

A finance analyst has four quarterly statements and one question: how did sales move through the year, and why? She also wants a chart for her slides, and she is tired of copying numbers out by hand.

The Claude Cookbook recipe "Using Haiku as a sub-agent", written by Alex Albert and published on March 13, 2024, works through this kind of job in Python with the Claude API. It uses an orchestrator and sub-agent pattern. Sub-agents are model calls that each handle one piece of the work, and the orchestrator is the model that directs them. In the recipe, Claude Haiku 5.5 sub-agents extract the relevant information from Apple's 2023 earnings release PDFs. Claude Opus 5.5 then generates the response to the question and creates an accompanying graph using matplotlib.